**An engineer is blocked and waiting for a yes**

Priya administers her company's Claude organization. One of her engineers hit his spending cap mid-sprint and asked for more room, and she wants to say yes from a script. The Claude API has a beta organization endpoint for this, Approve Spend Limit Increase Request. It acts on a pending spend limit increase request, meaning one that nobody has resolved yet. Priya puts the request's ID in the path parameter `spend_limit_increase_request_id` and sends a POST to `/v1/organizations/spend_limit_increase_requests/{spend_limit_increase_request_id}/approve`:

```bash
curl https://api.anthropic.com/v1/organizations/spend_limit_increase_requests/$SPEND_LIMIT_INCREASE_REQUEST_ID/approve \
    -H 'Content-Type: application/json' \
    -H 'anthropic-version: 2026-10-21' \
    -H "Authorization: Bearer $ANTHROPIC_API_KEY" \
    -d '{
          "amount": "50000",
          "period": "monthly"
        }'
```

The path identifies the request being approved, and the body carries the engineer's new limit.